Dispatchers at an ambulance-maintenance depot asked Claude for a vehicle's service history and got an error. The developer's habit is to open the internal server's code first, which often wastes an hour. For an MCP tunnel in Claude Enterprise, a failed request has three points of failure, and they are checked in a fixed order:

1. The tunnel client's connection to Anthropic.
2. The TLS handshake between Anthropic and the proxy.
3. The proxy's routing to the MCP server.

The evidence is the last 15 minutes of the `tunnel-client` and `mcp-proxy` logs. The service-history server comes into question only at the third point, where the proxy logs either `request completed` with that server's status or a proxy error. A research preview tunnel can be traced this way only on release 3.0.0 or later.